**Random, systematic and targeted selection compared in the sox-testing skill**

Pulling a sample for a revenue, procure-to-pay (P2P), IT general controls (ITGC) or close control is one of the jobs that the sox-testing skill is meant for. The skill belongs to the Finance & Accounting plugin in Anthropic's anthropics/knowledge-work-plugins repository, and its other intended uses are planning quarterly or annual SOX 404 testing, building a testing workpaper template, and evaluating and classifying a control deficiency. For sampling, it describes three methods.

| | Random | Systematic | Targeted |
|---|---|---|---|
| Role | Default for transaction-level controls | For periodic controls | Supplement to random, for risk-based testing |
| How items are picked | Random numbers | Fixed intervals from a random start point | Risk characteristics: high dollar, unusual, period-end |
| Requirement | Coverage across the full period | Representation across all sub-periods | Documented rationale |

Random and systematic selection both involve chance, but in different places: random selection draws each item by generated numbers, while systematic selection randomizes the starting point and then steps through at a fixed interval. Targeted selection is deliberate. It adds to a random sample for risk-based testing, and the reason for the targeted choices has to be written down.

The method decides which items are chosen; the size of the sample is set one step earlier. There the skill adjusts for three factors. Higher-risk controls require larger samples, controls with prior-year deficiencies need larger samples, and controls that external auditors rely upon may need larger samples.

Qualified financial professionals should review the skill's workpapers and assessments before use in audit documentation, since it does not provide audit or legal advice.